# Worked Example: Returning a Weather Result to Claude with Thinking On

A user asks about the weather in Paris through the Claude API. Claude replies with a `thinking` block, which carries a `signature`, and then a `tool_use` block that asks the application to run `get_weather`. The application runs the tool and builds the `messages` array for its second request:

```json
{
  "messages": [
    { "role": "user", "content": "What's the weather in Paris?" },
    {
      "role": "assistant",
      "content": [
        {
          "type": "thinking",
          "thinking": "",
          "signature": "EqMBCkYICxIM..."
        },
        {
          "type": "tool_use",
          "id": "toolu_01CswdEQBMshySk6Y9DFKrfq",
          "name": "get_weather",
          "input": { "location": "Paris" }
        }
      ]
    },
    {
      "role": "user",
      "content": [
        {
          "type": "tool_result",
          "tool_use_id": "toolu_01CswdEQBMshySk6Y9DFKrfq",
          "content": "20°C, sunny"
        }
      ]
    }
  ]
}
```

The `tool_use_id` in the result repeats the `id` of the call. The `thinking` block goes back ahead of the `tool_use` block, exactly as received, even though its text is an empty string. Any `redacted_thinking` block would also go back in its original position.

The reason lies in how turns work. Although the third message has the `user` role, it holds a tool result, so it extends the assistant turn instead of opening a new one. Claude picks up the same response and needs the reasoning that produced the call. That turn lasts until Claude gives its full response, whatever the number of requests. Applications that use the tool runner get this handling for free, since it sends the blocks back.

Thinking with tool use is stable on the Claude API, Amazon Bedrock (including bedrock-runtime), Claude Platform on AWS, Claude Models on Google Cloud (both Anthropic managed and Google managed), and Microsoft Foundry. It is eligible for zero data retention (ZDR), with restrictions for Covered Models.